To back a finding with the exact ticket, call or document it came from, Claude needs a path from the result to the underlying records. That path exists when each finding stays linked to its rows and whole conversations can be read for verbatim quotes. Rippit, the data platform plugin on the Claude marketplace, provides both the links and the ability to read conversations in full.